If a test attestation shows up twice in storage after back-to-back runs, the job that reads Security posture activities from Anthropic's Compliance API has failed its test. Consecutive scheduled reads of `GET /v1/compliance/activities` cover overlapping windows, so an `org_security_control_attestation_updated` activity can be returned by many runs. To expose the fault deliberately, let the job save a freshly made attestation activity and then execute it once more; the activity should remain stored a single time. The required step that this extra run exercises is deduplication on the activity's `id` field.